Someone changed a setting on an Amazon S3 bucket at a bicycle-parts factory, and a developer is listing who could have done it. The bucket receives data from the factory's Claude workspace, so Anthropic's IAM roles are on his list.

For three kinds of setting he can cross those roles off. On customer-owned storage for Enterprise Frontier Safeguards (EFS, in beta), Anthropic's roles can't change the bucket policy, versioning, or the lifecycle rules.

These settings are the ones that protect data under `slab/`. The bucket policy holds `NobodyHardDeletesSlabVersions`, a statement that denies `s3:DeleteObjectVersion` under `slab/` to all people and roles. While it stays and versioning is on, only the lifecycle rules can permanently delete those versions, and Anthropic's roles have no means to alter any of the three.